**Incident review (hypothetical): lookup answers slipped after a prompt rollout**

*System.* An engineering helpdesk bot runs Claude Haiku 4.5 (`claude-haiku-4-5-20251001`) as the executor on the Messages API, with the beta advisor tool (type `advisor_20260301`, header `advisor-tool-2026-03-01`). The executor does the work and can consult a stronger advisor model mid-task. The bot patches build scripts and also answers many retrieval questions about internal libraries.

*Change.* The team saw the bot editing scripts without consulting first. That matches known behavior: Haiku 4.5 applies the default advisor guidance conservatively, which suits research and lookup but forgoes early consults on coding that are dependably worth paying for. The team appended Anthropic's alternative Haiku coding block to the system prompt for all traffic.

*Finding 1: wrong scope.* The block is meant for Haiku executors running predominantly coding or write tasks, and it involves a trade. Compared with the built-in default on Anthropic's internal benchmarks, close variants gained about 7.5 percentage points of coding pass rate and gave up about 4 percentage points of browse-comprehension accuracy (n = 1,266). This bot's retrieval share is substantial.

*Finding 2: wrong placement.* The block was stacked beneath the standard suggested timing and advice blocks. It should have taken their place. It already contains its own instructions on when to call and how to weigh advice, followed by an instruction on design questions and a Hard rule requiring a consult before the first state-changing action.

*Remediation options for mixed traffic.*

1. Remove the Haiku block and return every request to the standard timing and advice blocks.
2. Make the swap conditional on a workload-type signal the application already computes.

The helpdesk already labels each ticket as a fix or a question, so the team chose option 2: fix tickets get the Haiku block alone, and question tickets get the standard pair.